The executive-briefing skill in Anthropic's claude-agent-sdk-demos repository includes a "Don't" list in its style guidelines. Claude should not use jargon or technical terms without explanation. It should not include lengthy background, and is told to link to an appendix instead. The list also rules out burying the recommendation, writing in the passive voice, and including information that doesn't drive a decision.